Two founders run a small cover-letter coaching product for career centers. One center's approval includes a capability that never switches on. They have gone through their records and confirmed that they marked the center only after accepting the full terms.

Their product offers Enterprise Frontier Safeguards (EFS) to customers on Claude Platform, and the symptom is a feature, such as `storage`, that stays `inactive`. The cause that a platform can check for itself is a mark made while it had only the zero data retention (ZDR) terms, which the founders have ruled out.

For any other cause, a platform asks its Anthropic account team. These founders don't have one, so they contact the Anthropic sales team at https://claude.com/contact-sales.